**Estimating non-reasoning output in a Claude Messages API response**

To estimate how many output tokens of a Claude Messages API response went to something other than internal reasoning, take the total output count and subtract the reasoning count. The result cannot be negative, since the reasoning count never exceeds the total. Treat it as an approximation rather than an exact figure. The total is `usage.output_tokens`, the reasoning count is `thinking_tokens` in the nullable `usage.output_tokens_details` object, and the calculation is:

```
output_tokens - thinking_tokens
```